**Firewall rules for the Microsoft 365 connectors in Claude Desktop**

*Network engineer here. Which outbound hosts must our laptops reach for Microsoft 365 access in Claude Desktop on third-party inference?*

The list depends on which connector you deploy. Devices using the remote connector, hosted by Anthropic, need egress to two destinations: `login.microsoftonline.com` and the connector host.

Devices using the local connector, built into the desktop app, call Microsoft 365 directly and need more:

- `login.microsoftonline.com`
- `graph.microsoft.com`
- your tenant's SharePoint and OneDrive hosts
- `*.svc.ms`

Both lists include `login.microsoftonline.com`. If you move from remote to local, add the Graph host, your tenant's SharePoint and OneDrive hosts, and the `*.svc.ms` wildcard.